The `/context` command in Claude Code gained actionable suggestions in version 2.1.74, released March 12, 2026. After that update, the command identified three kinds of issue: tools that are heavy on context, memory bloat, and capacity warnings. It paired these findings with specific optimization tips.

```
/context
```